`anthropic-organization-id` is the Claude API response header to read when you need the owner of a regular key during a `limited` sandbox migration in Claude Managed Agents (beta). Make that call from outside the sandbox. The method does not apply to a Claude Code routine token, meaning a token that code sends to a `/v1/claude_code/routines/` URL. Never test one, because a valid request starts a run. Instead, switch to the claude.ai organization that owns the routine and read the **Organization ID** in claude.ai > Settings > Account, or ask the routine's owner.